**Three effects of `--format raw`**

`--format raw` is an output format of `ant`, the Claude API's command-line tool. It prints the raw JSON bytes of the response body. It does not auto-paginate, unlike normal list commands. On list endpoints, it points `--transform` (a GJSON path filter) at the pagination envelope, where the filter would otherwise run once per item.

```bash
ant models list --format raw
```

The flag `--raw-output` shares a word with it but serves another purpose, which is stripping the JSON quotes from string results.